Several times a day, Sofia's code review tool prints an ID in her Claude Code session. She scrolls up, copies it, opens a browser, and pastes it into the address bar.

The `footerLinksRegexes` setting in Claude Code is meant for this: it turns IDs printed by project CLIs, such as review tools and issue trackers, into session links. When a regex matches turn output, Claude Code renders an extra clickable badge in the footer below the input box. Turn output means tool results, including file contents and fetched pages, as well as Claude's own responses.

An entry in her user settings pairs a pattern with a link template. This one matches issue keys, and Sofia can adapt it to her review IDs:

```json
{
  "footerLinksRegexes": [
    {
      "type": "regex",
      "pattern": "\\b(?<key>PROJ-\\d+)\\b",
      "url": "https://issues.example.com/browse/{key}",
      "label": "{key}"
    }
  ]
}
```